Midway through a graded task, a developer using Claude Managed Agents (beta) may decide the goal was wrong and want to define a different one. Work on the active outcome has to pause, and the event for that is `user.interrupt`. It yields a `span.outcome_evaluation_end` event marked `interrupted` in its `result` field, which clears the way for a new outcome. Handlers should expect this end event whether or not grading had started, and should accept an empty string for `outcome_evaluation_start_id` when no `outcome_evaluation_start` preceded the interrupt.